`com.anthropic:anthropic-java-bedrock` is installed together with `com.anthropic:anthropic-java` when the Anthropic Java SDK calls Claude on Amazon Bedrock's `bedrock-runtime` endpoint. Both artifacts stay on major version 2. Gradle expresses that as `2.+`:

```groovy
implementation("com.anthropic:anthropic-java:2.+")
implementation("com.anthropic:anthropic-java-bedrock:2.+")
```

Maven uses the range `[2.0.0,3.0.0)` for each. Anthropic's example that lists available models also requires `software.amazon.awssdk:bedrock`, AWS's Bedrock client, in the build.